Mei manages devices for a game studio and has the provider, project and workspace entries written. What she can't place is where a client secret, a file location or a script location should go.

Those belong in method-specific configuration keys of Claude Desktop on 3P (19.9903.0 or later) for Claude Models on Google Cloud (Anthropic managed), the Claude API that Anthropic operates and bills through Google Cloud:

| Method | Key | Value |
| - | - | - |
| In-app Google sign-in | `inferenceVertexOAuthClientId` | OAuth client's ID |
| In-app Google sign-in | `inferenceVertexOAuthClientSecret` | OAuth client's secret |
| Credentials file | `inferenceVertexCredentialsFile` | File's absolute path |
| Helper script | `inferenceCredentialHelper` | Script's absolute path |

The studio's artists will sign in through the browser, so Mei sets the two OAuth keys and updates their machines to 19.28495.1 or later, the minimum for that method. Every method except the helper script also needs `inferenceModels`.